**Connector and name requirements for a declared MCP App icon**

Two requirements for a declared icon, the custom image Claude can show for an MCP App, concern the connector rather than the image file. First, the connector must either have a Verified listing or be a custom connector whose address matches no directory listing. Second, the names are checked: the tool's title, and the name of a custom connector, have to leave out both Claude's name and Anthropic's name.